**One database behind a hosted agent**

Claude Managed Agents is a service in which Anthropic runs the agent loop and the sandbox, and developers drive it through the Anthropic SDK's beta surface (`client.beta.*`). An agent running there often needs business data that lives elsewhere. The Claude Cookbook recipe "Fraud Review Agent with MongoDB Atlas and Claude Managed Agents", published June 22, 2026, shows one way to supply it. MongoDB Atlas acts as the agent's retrieval engine, graph store and system of record, connected through standard Managed Agents patterns only: custom tools and MCP toolsets. No platform-level MongoDB integration is needed.

Responsibility is split along a clear line. Anthropic's side hosts the loop and the sandbox. The developer's application owns the data path to MongoDB. The database credential never enters the agent context or its sandbox, so the agent reasons over what MongoDB retrieves without holding the means to connect.

The recipe also argues for a single engine. Most agent stacks combine three or four systems: a vector database for semantic search, a keyword engine, a graph store for relationships, and an operational database for the records. Each seam between them adds an integration, a credential, and a place where the agent's view of the world can drift. The recipe replaces them with one cluster, one query language and one `pymongo` connection in Python.

MongoDB's role here should not be confused with agent memory. Managed Agents manages its own memory features natively on the platform. The Atlas cluster is the operational data store, controlled by the application. The two are complementary, so adopting one does not rule out the other.